A code-review bot runs as a Kubernetes pod and calls Claude using its Idira identity. The team wants a fresh token available to the app container without it being written to disk.

For Workload Identity Federation with Idira Secure Workload Access (SWA), add spiffe-helper to the pod as a sidecar. It keeps a current JWT-SVID, the short-lived identity token, in a file that the Claude API SDK reads.

1. Have the sidecar run `spiffe-helper -config helper.conf` as the same user as the workload.
2. Mount `helper.conf` in the sidecar's working directory, for example from a ConfigMap.
3. Create an `emptyDir` volume with `medium: Memory`, and mount it at `/run/swa-agent/anthropic` in both the sidecar and the application container.

The memory-backed volume keeps the token off disk. Its path matches `cert_dir` in `helper.conf`. The sidecar also needs a `hostPath` mount of `/tmp/swa-agent/public` to reach the SWA Agent.